A greenhouse monitoring service written in Rust collects sensor readings, and its developer wants a plain-language comment on them from Claude. He already has a client from `Client::from_env()?` and needs to phrase the request and send it.

In the Anthropic Rust SDK, a call to Claude's Messages API starts with `MessageCreateParams::builder()`. The `model` method takes `Model::ClaudeOpus5_6` for Claude Opus 5.6, `max_tokens` takes 1000 in this example, and `messages` receives an array holding a user turn made by `MessageParam::user`. Once `build()` has produced the parameters, `client.messages().create(params)` sends them. The call is async, so it ends in `.await?`.

```rust
let question = MessageParam::user(
    "Humidity rose from 60 to 90 percent overnight. What could explain it?",
);
let params = MessageCreateParams::builder()
    .model(Model::ClaudeOpus5_6)
    .max_tokens(1000)
    .messages([question])
    .build();
let message = client.messages().create(params).await?;
```